**The `--dry-run` and `--yes` flags of Claude Code's `/import`**

`/import` copies OpenAI Codex, Google Gemini CLI, or Cursor (v2.1.265 or later) configuration into Claude Code. `--dry-run` previews the import and writes nothing, while `--yes` skips the interactive picker.

```
/import gemini --dry-run
```

In non-interactive mode with `-p`, `/import` lists what it found and gives you the command that confirms the import. The command is unavailable on Amazon Bedrock, Google Cloud's Agent Platform, Microsoft Foundry, and Claude Platform on AWS, through a Claude apps gateway, or with feature-flag fetching turned off.